**When is a `.local.md` settings file worth using for a Claude Code plugin, and what does it offer?**

The plugin-settings reference in Anthropic's plugin-dev toolkit recommends the `.claude/plugin-name.local.md` pattern for any plugin that needs user-configurable behavior or state persistence. By its account, the pattern provides simple, human-readable configuration with per-project settings. It describes the file as version-control friendly because it is gitignored, and as easy to parse with standard bash tools. One file supports two kinds of content: structured config in YAML frontmatter and freeform content in markdown. The ralph-loop plugin, for instance, keeps loop configuration in the YAML and its prompt in the markdown body.